Memory store writes made through the Claude API return 403 from a `limited` cloud sandbox in Claude Managed Agents (beta). The error is marked "already fails", so it applies before December 14, 2026, and it applies whichever organization owns the key. It covers creating, updating or deleting memory stores or memories, archiving a memory store, and redacting a memory version. File access is separate: the agent can still read and write files in stores mounted under `/mnt/memory/`, within each store's access mode.